# Spot the Bug: Four Faulty `block_binding` Snippets for the Claude API

Each fragment below was meant to enforce preserved thinking, the Claude API check that a replayed `thinking` block matches the history before it. Enforcement is requested per request: `prefix_mismatch_behavior` set to `"error"` or `"drop_block"`, together with the beta header `anthropic-beta: thinking-binding-controls-2026-08-01`, turns it on and adds the report to the response.

**A.** No beta header is sent.
```json
"thinking": {"type": "adaptive", "block_binding": {"prefix_mismatch_behavior": "drop_block"}}
```

**B.** The header is sent and the field name is shortened.
```json
"thinking": {"type": "adaptive", "block_binding": {"mismatch_behavior": "drop_block"}}
```

**C.** The header is sent to Claude Fable 5.2.
```json
"thinking": {"type": "enabled", "block_binding": {"prefix_mismatch_behavior": "drop_block"}}
```

**D.** The header is sent to Claude Sonnet 5.5.
```json
"thinking": {"type": "between_tools", "block_binding": {"prefix_mismatch_behavior": "drop_block"}}
```

## Answers

**A.** The body is right, but the object needs the header. Today the result is a 400 ending in `block_binding: Extra inputs are not permitted`, which is no sign that the check ran.

**B.** `mismatch_behavior` is the wrong name; it must be `prefix_mismatch_behavior` exactly. The migration probe, the tool that replays captured requests, strips any other key under `block_binding` and names it.

**C.** Claude Fable 5.2 returns a 400 for `enabled`. Use `adaptive`, the type for models that run the check and the one Claude Fable 5.2 runs with when `thinking` is omitted.

**D.** On Claude Sonnet 5.5, `"between_tools"` does not accept `block_binding`. To measure drops for such traffic, replay it as `adaptive`, which yields the same verdict.